**A support lead whose screenshots are invisible**

Amara uploads a Word troubleshooting guide to Claude and asks which error appears in the third screenshot. The guide's written steps come through, but the screenshot's content doesn't.

For documents that aren't PDFs, such as DOCX, ODT, RTF or EPUB files, Claude extracts the text and nothing else. Pictures embedded in those files can't be read or interpreted.

Amara has two ways to get the screenshot seen. She can upload it as its own image in a supported format (JPEG, PNG, GIF or WebP), or copy it and paste it into the chat from her clipboard. She can also save the guide as a PDF, because Claude analyzes both text and visual elements in PDFs of 100 pages or fewer.